Testers at a language-exchange startup keep reporting a blank call screen, and QA engineer Lindiwe cannot tell whether setup broke or the connection to the call did. The app's Android code runs straight through without looking at either outcome. The join example in the Video SDK skill of the partner-built Zoom plugin for Claude (anthropics/knowledge-work-plugins) tests each result before it continues, using Kotlin's `check`. After initialization it has:

```kotlin
val initResult = videoSdk.initialize(initParams)
check(initResult.isSuccess) { "SDK init failed" }
```

After `videoSdk.joinSession(...)` returns its `joinResult`, the example has a second test:

```kotlin
check(joinResult.isSuccess) { "Join failed" }
```

The two messages differ, so "SDK init failed" points to initialization and "Join failed" points to the join. The first check stands before the listener is added and the join is attempted, and the second stands before video and audio are started.